**Identifying a beta skill version in Java: `skver_…` IDs instead of timestamps**

A Unix timestamp in a `version()` field was once part of a beta skill version in the Anthropic Java SDK. Release 2.59.0, published 2026-08-27, took that field away and made an identifier of the form `skver_…`, read with `id()`, the way to address a version. Upgrading code also met new type names, because the `Version*Response` classes gave way to `BetaDeletedSkillVersion` and `BetaSkillVersion`.

```java
// Before 2.59.0: version() held a Unix timestamp
// 2.59.0: id() on BetaSkillVersion
skillVersion.id();
```